**What does a successful Claude refusal retry look like in the output?**

*Question:* I wrote a Python loop that tries `claude-haiku-5-5`, then `claude-sonnet-5-5` if the first returns `stop_reason: "refusal"`. How do I confirm that the second model took over?

**Answer:** After the loop, print two fields from the final Claude API response:

```python
print(response.model, response.stop_reason)
```

If Claude Haiku 5.5 declined and Claude Sonnet 5.5 answered, you'll see:

```text
claude-sonnet-5-5 end_turn
```

The first value names the model behind the final response, which here is the second one in your list. The second value is `end_turn` instead of `refusal`, showing that this attempt was not declined.